Building a workspace from a description, while staying inside the chat, is what one Claude marketplace listing promises its users. In the listing's words: "Say what you need and your Space takes shape - diagrams, shapes, text, connectors, Kanban boards, and more - without leaving the chat." The step required first is to connect Vani to Claude. The plugin making this claim is Vani by Zoho, and Space is its term for the workspace being built.